A tools engineer maintains her company's Claude Code plugin, which sometimes writes an environment value while handling a request from a plugin an employee installed. She asks whether the company's hooks will see that value as a company decision.

According to the sec-default README in Claude Code, a write counts as the organization's only when no person's plugin stands behind it. A write made while serving a person's plugin, or in a call a person's plugin raised, is a person's. So is an organization's write whose value a hook changed before it was made. A plugin built into the CLI counts here as a person's does, except sec-default in its seat. The distinction matters because organization-defined hooks start from the environment as it stood before a person's plugin's `$.env.set` writes, while an organization's writes still reach them.